Darius automates deal closing at a Zoom reseller. A customer asked for one change to a price proposal and then accepted it, so his script must edit the proposal and send it on to be set up. The Zoom Commerce API does these with two PATCH operations in its Quote tag, as listed in the partner-built Zoom plugin (GitHub repository anthropics/knowledge-work-plugins):

```
PATCH https://api.zoom.us/v2/commerce/quotes/{quoteReferenceId}
PATCH https://api.zoom.us/v2/commerce/quotes/{quoteReferenceId}/fulfillment
```

The first, `updateQuote`, updates a subscription quote for a Zoom partner. The second, `provisionQuote`, submits a subscription quote for provisioning. Both use the same method and name the quote with `{quoteReferenceId}`; the `/fulfillment` suffix is what separates submitting from editing. The plugin's reference says to check each operation's exact scopes on the Zoom API Hub operation page before implementation.